**Does deleting one conversation in Claude remove it from model training?**

It removes it from future training only. On Claude's consumer plans (Free, Pro and Max), a chat that you delete from your chat history will not be used to train future models. Deletion has a limit, however. If that chat's data is part of a model training run that is already in progress, it will still be included in that run, and it will still be included in any model that has already been trained. So deleting a chat is a way to keep a particular conversation out of later training, but it doesn't undo training that has begun or finished.